**Can a genealogy agent's script still call a model directly?**

A family-history app has an agent whose script summarizes old parish records by sending its own Messages API requests from a `limited` cloud sandbox in Claude Managed Agents (beta, header `managed-agents-2026-04-01`). The developer asks which of those requests will stop working.

Two rules decide it, and both roll out in stages from December 14, 2026. First, requests that redeem a fallback credit, which some Messages API requests do, fail with any key: 400 for the session's organization and 400 or 403 for another organization. Second, when another organization owns the key, Messages API, Message Batches API, Models API and similar requests fail in general with 403.

So the developer checks who owns the script's key, and moves any request that redeems a fallback credit or uses another organization's key out of the sandbox.